**What a fallback to an older model costs**

If an application falls back from Claude Fable 5.1 to Claude Opus 5 or Claude Fable 5 in the middle of a conversation, it gets a normal response, produced without the reasoning that Claude Fable 5.1 wrote earlier. Neither older model can read Claude Fable 5.1's `thinking` blocks, so the Claude API omits them for that call only and charges nothing for the omitted tokens. The client's `messages` history is untouched and still holds them. This direction of model switch is called a downgrade.